Luca runs the product team for a writing app that uses the Claude API. Anthropic has flagged a message for his organization to look at, and he wants to read what was sent and what came back.

The Claude API's beta Get Review Item endpoint returns a message that Anthropic flagged for the caller's organization to review, including its request and response:

```http
GET /v1/compliance/review/items/{item_id}
```

Luca's app registers its end customers as user profiles, each with an ID that is sent on the requests made for that customer. This affects the call. If the message was recorded with a user profile, the caller sends the profile's ID in the `anthropic-user-profile-id` header. The flagged message in Luca's case was recorded with a profile, so he adds `anthropic-user-profile-id` with that profile's ID and puts the item's ID in place of `{item_id}`.